# The MCP Governance Working Group: Mission and Voice

The Model Context Protocol (MCP) project organizes community work into Working Groups (WGs) and Interest Groups (IGs). The Governance Working Group is chartered as a Working Group, and its subject is the way the project runs itself. Its mission is to refine, document, and steward MCP's governance processes and community values, so that the project has a single home for revising its governance documentation as it grows.

Two parts of that mission concern culture. First, the group stewards MCP's stated community values. A values workshop is in progress, and the group is responsible for landing it as a public artefact under `docs/community/`. Second, the group encourages mentorship. In v0.1 of its charter, mentorship is treated as a culture and not as a formal pairings program. The group also stewards practice for moving across the tiers of the contributor ladder, the progression through which people advance in the project, in coordination with SEP-2148.

The group is also a voice channel from the community to the Core Maintainers. Both contributors and observers can raise a concern, either in the `#governance-wg` channel or at the group's monthly working session. When a concern needs Core Maintainer attention, the group's Lead carries it to the monthly meeting of Core Maintainers plus WG/IG leads. This channel is advisory and non-binding, so a concern that is surfaced does not oblige Core Maintainers to act in a particular way.

The charter also records two ambitions, and neither is a role that the group holds today. Over time, the group aspires to evolve into a standing consultation forum for contested governance decisions. In the longer term, it aspires to support representative community participation in the broader MCP organization.